**Is there a setting that sends an image through untouched?**

A developer who wants Claude to see an image at its submitted size can forbid resizing, but that is narrower than switching off all processing. Claude still pads the image, without losing any content, and still converts its format and corrects its orientation. Nor does any value of the setting raise the ceilings: an image over 8,000 px on its longest side is refused regardless, as is one that breaks the tighter per-image limit on many-image requests. The setting in question is `"transformations": {"oversized_image": "error"}` on the Messages API image block.